When an AI tool gives Hana, a pharmacy student, a set of revision notes, she skims the final text, decides it reads well and files it. A classmate later points out problems she never looked for. Hana wants a more thorough habit for checking AI help than a quick read of the result.

The AI Fluency Framework, taught in Claude Academy's AI Fluency for Students course, addresses this through Discernment, one of its four Ds alongside Delegation, Description and Diligence. Discernment is critical evaluation carried out at all three levels: product, process and performance. These match the three aspects that Description covers when communicating with an AI. Hana's skim of the finished notes leaves levels unexamined, so her new habit is to evaluate critically at each of the three.